Weeks after a trial run of his board-game rules assistant, a hobbyist developer notices that the old test conversations are still there, full transcripts included. He had assumed that they would vanish once the agent stopped answering.

This is how Claude Managed Agents (beta, header `managed-agents-2026-04-01`) is designed. Its sessions are stateful resources, and a session's transcript persists until the developer deletes it. To get rid of the old test runs, he uses the delete operation on each session he no longer wants. Listing sessions through `GET /v1/sessions` helps him find them first.

Stored state also bears on data retention terms. Managed Agents sessions are not eligible for zero data retention (ZDR). The single exception is self-hosted Managed Agents under Legacy ZDR. Outside that exception, sessions fall outside ZDR, and deletion is the step that ends a transcript's persistence.